**Keeping file names out of curl's form arguments in Asana uploads**

A comma, semicolon or double quote (`,`, `;`, `"`) in a file name is read by curl as further files and options. Uploads to Asana through `POST /attachments` should therefore never use `file=@NAME`, nor copy the original name into `filename=`. The prescribed form feeds the content on stdin with `file=@-` and supplies a plain, hand-typed name. For a file named by another person, `find DIR -type f` (it skips symlinks) gets the path into `$f`, and the command ends with `< "$f"`. This guidance comes from the reference of the asana-api skill in Anthropic's claude-tag-plugins repository.